A 503 from the Compliance API's Security posture endpoint is retried according to `error.details.error_code`. When the code is `posture_evaluation_failed`, on an `overloaded_error`, the result could not be produced: wait for `retry-after` and try again, and contact Anthropic support once if it recurs for one organization on later runs. When there is no `error_code`, the failure is temporary and calls for exponential backoff. A 504 `timeout_error` is handled with the same backoff.